**Questions and Answers on the Amazon Selling Partner Plugin**

Amazon Selling Partner is a beta plugin that connects an Amazon Seller Central account to Claude. These answers follow the descriptions on its Claude marketplace page.

**Which skills are shown for the plugin?**
Six named skills appear. Three concern product listings: `listing-buyability`, `listing-compliance` and `listing-issues`. The remaining ones are `fba-inbound-management`, `finance-month-end-closer` and `invite-secondary-users`.

**Can more than one person on an account be invited to use it?**
The `invite-secondary-users` skill exists for that purpose. It helps someone in one of three roles, namely the Seller Central account owner, an administrator or a permissions manager, invite their secondary users to the Selling Partner plugin.

**What helps when Amazon sales have gone down?**
A slash command, `/sp-sales-drop`, is built for that situation. It diagnoses the reason for the drop and gives the seller safe next steps.

**What kinds of problem does `listing-issues` fix?**
Its scope is problems that surface as reported issues on a listing. Those fall into two groups: missing or invalid attributes, and suppressions that are tied to an issue.

**How does `listing-issues` approach a listing's issues?**
The skill reads the issues on the listing, taking in their severity and their enforcement, and it prioritizes them.

**Who approves the plugin's actions?**
The seller does. According to the marketplace page, sellers review and approve every action, without going back to Seller Central.